**Decision Guide: Who Qualified for the Claude 4 Invite Sweepstakes?**

Anthropic, PBC accepted entries to the Claude 4 Invite Sweepstakes, a referral promotion for Claude.ai users, from May 22, 2025 at 9am ET through June 4, 2025 at 9am ET. These questions settle whether a person could take part during that window.

**Did the person have a registered Claude.ai account?** An account was required. Payment was not, because no purchase was necessary to enter or win.

**Was the person 18 or older?** Anyone under 18 years of age was ineligible.

**Where did the person live?** Residents of the United States qualified unless they lived in Florida, New York or Rhode Island. Outside the United States, the eligible places of residence were Argentina, Austria, Barbados, Bermuda, France, Germany, Ireland, Japan, Latvia, New Zealand, Serbia, South Africa, South Korea, Switzerland and the United Kingdom. A resident of any unlisted country did not qualify, and the sweepstakes was void where prohibited.

**Was the person connected to Anthropic?** Employees of Anthropic, PBC and of its affiliates were excluded, along with their immediate family members.

**Did the person enter honestly?** Someone who passed every check above could still be removed. Any robotic, automatic, programmed or similar entry method voided all of the entries and resulted in disqualification, and entering more than the permitted number of times had the same effect. The Official Rules also barred using multiple email addresses, identities or devices to get around the entry limit.